`usage.speed` is a field in the Claude API response that reports the speed a request ran at. It became the place to look after June 29, 2026, when fast mode was removed for Claude Opus 4.6. A request to `claude-opus-4-6` carrying `speed: "fast"` did not return an error, ran at standard speed and was billed at standard rates instead of premium pricing. Keeping fast mode required migrating to Claude Opus 4.8.